The `auto` policy is the recommended permission policy for the majority of tools in Claude Managed Agents (beta). It has the server determine whether a call is allowed, denied, or sent to you, and those checks aren't billed on Anthropic-hosted Claude Managed Agents. Its limit is that a call can run with nobody having approved it. Where a person has to approve each call, set `always_ask` instead.